**Decision guide: when to use `fto-triage` and how far to rely on it**

This guide covers the `fto-triage` skill in the `ip-legal` plugin of Anthropic's claude-for-legal repository. FTO means freedom to operate.

**If a product, process or feature is being evaluated for blocking patents,** the skill applies. It also applies when someone asks whether anything stops a launch, or when you want a claim-chart first pass against the most plausible patents before patent counsel's review.

**If you need to decide whether to launch, make, use, sell or import,** the triage is not the basis. Its disclaimer, headed "This is not a freedom-to-operate opinion," calls that a business decision informed by a formal FTO study and counsel's judgment. A registered patent attorney or agent evaluates before anyone relies on the triage for a product decision.

**If the disclaimer seems repetitive,** it is meant to be. The skill names it the loudest guardrail in the plugin and instructs Claude to place it at the top of every output, unsoftened.

**If the list of flagged patents looks long,** that is consistent with a deliberate rule. The skill treats over-flagging as a "two-way door," because an attorney can trim the list in a read-through. Under-flagging a blocking patent is a "one-way door," which it describes as "a product launched, a deposition a year later, treble damages on the table."

**If the triage surfaces a patent and the company wants to proceed,** consider the exposure that the skill describes. Patent infringement is strict liability, and willful infringement triples damages under 35 U.S.C. § 284. Knowing about a patent and going ahead anyway can lead to willfulness.